Among the things the growth-pulse skill in Anthropic's Small Business plugin tells Claude not to do, two concern how it starts and how it sounds. It should not ask permission before pulling data from connected tools; the skill's reasoning is "The skill was invoked. Run it." It also should not manufacture urgency. When a business's growth is steady, the pulse, a one-page report on whether sales and marketing are working, is supposed to read as steady.